**Q: Our chatbot rewrites its system prompt every few turns and rebuilds `messages` itself. Any trouble on Claude Fable 5.2?**

Yes. Every Claude Fable 5.2 request gets a prefix check, which catches edits to earlier parts of a conversation. If you change `system`, `tools` or earlier messages mid-conversation, the thinking that already follows the change becomes invalid. A later request that sends those thinking blocks back fails the check and receives a 400 error.

Your chatbot is exposed because it builds the `messages` array itself, so review what it alters between requests. Nothing changes for conversations whose history is managed by Claude Code, claude.ai, Claude Managed Agents or the Claude Agent SDK.